Specialist behavior in a particular domain can be given to a general-purpose agent through files that describe the domain's workflows, context, and best practices. The agent draws on those files automatically whenever they are relevant to what it has been asked to do, and the same files can be reused. Claude Managed Agents (beta) calls these filesystem-based resources skills, and all of them operate in this one way.